**The supported models, sorted by version instead of by family**

Teams often think about models by version number. The table below regroups the twenty models that the Claude Console's builder for Claude Managed Agents supports, using the version part of each ID.

| Version part | Supported IDs |
| --- | --- |
| `5-6` | `claude-opus-5-6`, `claude-sonnet-5-6` |
| `5-5` | `claude-opus-5-5`, `claude-sonnet-5-5`, `claude-haiku-5-5` |
| `5-2` | `claude-fable-5-2`, `claude-mythos-5-2` |
| `5-1` | `claude-fable-5-1`, `claude-mythos-5-1` |
| `5` | `claude-fable-5`, `claude-mythos-5`, `claude-opus-5`, `claude-sonnet-5` |
| `4-8` | `claude-opus-4-8` |
| `4-7` | `claude-opus-4-7` |
| `4-6` | `claude-opus-4-6`, `claude-sonnet-4-6` |
| `4-5` with a date | `claude-opus-4-5-20251101`, `claude-haiku-4-5-20251001` |
| `preview` | `claude-mythos-preview` |

Several patterns stand out in this arrangement. The `5-2` and `5-1` rows contain only Fable and Mythos models. Opus is the sole family in the `4-8` and `4-7` rows. Haiku appears twice, and `claude-sonnet-4-6` is the one Sonnet entry below version 5. By family, the totals are seven Opus, four Sonnet, four Mythos, three Fable and two Haiku models.

No row is exempt from beta status, since the Console agent builder is in beta on every model. Managed Agents itself is in beta on its two platforms, the Claude API and Claude Platform on AWS.

After picking a model, a developer still has to see how the configured agent behaves. Console's inline session runner starts a test session, accepts messages and displays the event stream on the same page, and it is the fastest way to confirm that the system prompt and tool selection work as intended.